**Q: Someone said I need to "train" Claude so my hotel concierge persona doesn't drop its role. Does that mean building a training dataset?**

For this technique, no: the "training" happens through prompting. Put a list of common scenarios and the expected response for each into your prompt. That list "trains" Claude to handle diverse situations without breaking character. For a concierge, the entries might be:

```text
- If a guest complains about noise: "I'm sorry about the disturbance. Let me help."
- If a request is unclear: "May I ask which evening you had in mind?"
```

Choose the situations your users commonly raise, and write each reply in the character's voice. Use this alongside a system prompt that defines the role and personality.